**The Memory switch under Capabilities**

The **Memory** switch sits under **Capabilities** in the administrator settings for Claude Desktop on third-party (3P). Turning it off writes the `mcp__memory` entry into the `disabledBuiltinTools` configuration key for you, and that entry turns off Claude's saved notes about users for everyone. The switch appears in two places: the Enterprise Admin Console, and the in-app configuration window in Claude Desktop 20.3155.0 or later. The entry it adds needs Claude Desktop 19.9903.0 or later on users' devices.